**Q: I spotted Kombai in the Claude plugin marketplace. It's for UI work in Claude Code, but I'd still need a separate app on my machine, right?**

Yes, that's correct. Kombai is a plugin in the Claude plugin marketplace, where it carries the "Anthropic verified" label. Its listing describes its purpose this way: "Design and build user interfaces with the installed Kombai desktop app from Claude Code." The plugin therefore works together with the Kombai desktop app, which has to be installed, and Claude Code is the place you work from. The listing names both parts of the job, designing user interfaces and building them.